**Q: What order should I validate an LLM-generated security patch in?**

Go from the cheapest check upward. Anthropic's guide "Using LLMs to secure source code" (May 27, 2026) lays out a four-step ladder:

1. **Build.** The patch compiles and the new tests pass.
2. **Try to reproduce.** The original proof of concept (PoC), the demonstration that triggered the bug, should stop working. This catches ineffective patches.
3. **Check for regressions.** The original test suite still passes. This catches broken or over-restrictive patches.
4. **Re-attack.** A fresh discovery agent, one that hunts for vulnerabilities, runs an adversarial check. This catches incomplete patches.